code-reviewer is a subagent template in the claude-automation-recommender skill of Anthropic's claude-code-setup plugin, intended for automated code quality checks on large codebases. A subagent is a specialized Claude instance with its own context window and tool access. The skill recommends code-reviewer when a project has more than 500 files, when code changes frequently, or when a team wants consistent review. It reviews code in parallel while the developer continues working. The template uses the sonnet model, chosen for balanced quality and speed, with the tools Read, Grep, Glob and Bash.